Someone who used Claude through a Team or Enterprise plan, or through the API and its Console, could not enter Anthropic's referral drawing for four months of the Max plan. Neither could anyone under 18. The people who qualified were existing users aged 18 or older on the Free, Pro or Max plan who were located in an eligible country or region. These plan and age limits belonged to the Claude 4 Invite Contest.